An administrator at a holding group pulls a combined Claude token report for the parent organization and its five child organizations. Grouped by organization, the report lists only four, though the fifth was busy all month. The missing child has HIPAA readiness enabled.

This is how the Claude API's beta endpoint `GET /v1/organizations/analytics/usage` behaves. A parent organization's report across its child organizations leaves out every child that has HIPAA readiness enabled, so the combined total covers only the remaining children.

```
GET /v1/organizations/analytics/usage?starting_at=2026-03-01T00:00:00Z&group_by[]=organization_id
```

If the parent has child organizations and all of them have HIPAA readiness enabled, the request returns a 400 error. An organization with HIPAA readiness enabled also gets a 400 on its own requests to this endpoint. The call requires an API key with the `read:analytics` scope, or an Admin API key.